**Adding query data to a reference model without full retraining**

When an annotated scANVI reference model already exists and new, unannotated query cells need cell type labels, the model can be extended with the query data instead of being retrained from scratch. This incremental approach preserves the reference. In Anthropic's knowledge-work-plugins repository on GitHub, the bio-research plugin's scvi-tools skill lists it as Option 3 in its label transfer reference, after training a new model (Option 1) and using a pre-trained model (Option 2). The method is called scArches.